**Q: Skill names in Claude for Manufacturing?**

A: The skills in the Claude for Manufacturing plugin include these six:

- **breakdown-diagnosis** is used when a machine goes down.
- **breakdown-to-next-report** carries a breakdown through to the next day's production report.
- **custom-connector** links the plugin to a manufacturing system that has no vendor MCP (Model Context Protocol) connection.
- **customer-inquiry-intake** reads a customer RFQ (request for quotation) in whatever shape it arrived.
- **daily-production-report** produces the morning production report.
- **data-consolidate** joins scheduled exports and connector data into one working dataset.

Two of these deal with breakdowns, two with system access and data, one with customer inquiries and one with daily reporting.